Standardized reports and custom schemas call for outputs that keep a consistent structure and match exact specifications. Anthropic says a customized model can produce such outputs, which supports compliance with regulatory requirements and internal protocols. It named this benefit "Consistent, brand-aligned formatting" in its July 10, 2024 announcement of fine-tuning for Claude 3 Haiku in Amazon Bedrock.